Gardeners ask a Claude-powered plant-care app about watering, pests and pruning. Its developer improved the app's reference notes round after round, and the early edits lifted the eval score quickly. Lately each new paragraph of plant facts changes nothing, and he wonders whether he is writing the wrong paragraphs.

The Claude API hill-climbing workflow (`/claude-api hillclimb`) explains the slowdown. Its loop of analyze, apply and run rests on an assumption: that every failure is caused by the artifact, meaning the thing being tuned. That assumption holds while there are easy content gaps to fill. Afterwards, the failures that remain come more and more from four other places: the grader, the harness that runs the cases, the way the artifact is structured, or plain variance. A further content round cannot move those, so his next step is to find out which cause lies behind each remaining failure.